**Which upstreams a developer reaches, by group membership**

A developer in both `payments-eng` and `search-eng` tries `bedrock-payments` first, fails over to `bedrock-search`, and ends at `bedrock-shared`. Someone in only `payments-eng` skips `bedrock-search`, someone in only `search-eng` skips `bedrock-payments`, and someone in neither has just `bedrock-shared`. These paths result when a Claude apps gateway lists those three upstreams in that order, with `groups: [payments-eng]` on the first, `groups: [search-eng]` on the second and no list on the third. The `groups` key requires Claude Code v2.1.314 or later on every gateway replica.